The `tool_runner` in the Anthropic Python SDK (0.74.1 or later) performs compaction when `compaction_control` is enabled and token usage exceeds the threshold. As described in a Claude Cookbook guide from November 24, 2025, it follows five steps. It pauses before the next API call. It injects a user message asking Claude to summarize progress. It receives a summary wrapped in `<summary></summary>` tags, which guide the model and are not parsed. It replaces the whole conversation history, tool results included, with that summary alone. It then resumes the task from the compressed context. For Opus 4.6, server-side compaction is the recommended alternative.